A solo developer wants her everyday agent model to ask a smarter one for help when it gets stuck, but she dreads writing code to pause the loop, call a second model and splice in the answer.

The Claude API's advisor tool (beta) removes that work. It pairs an executor model with a higher-intelligence advisor model that the executor can consult mid-generation for strategic guidance. The executor runs the loop. When it hits something that needs deeper reasoning, it calls the advisor, receives a plan or course correction, and continues.

All of this happens server-side inside a single request, so there are no extra round trips on her side. She declares the advisor in her tools array, as in Anthropic's May 13, 2026 example with `claude-sonnet-4-6` as executor:

```python
{
    "type": "advisor_20260301",
    "name": "advisor",
    "model": "claude-opus-4-7",
},
```

The request also needs the `advisor-tool-2026-03-01` beta.